**Pre-launch checklist for an agent that uses the advisor tool**

Use this list before shipping a Messages API agent with the advisor tool (type `advisor_20260301`, beta header `advisor-tool-2026-03-01`), in which a faster executor model consults a higher-intelligence advisor model. The tool is in beta on the Claude API, Claude Platform on AWS, and Claude Models on Google Cloud (Anthropic managed).

- [ ] **The per-call cap is in range.** If the tool definition sets `max_tokens`, the value is at least 1024. It also stays at or below the advisor model's own output cap, because a higher value produces a 400 error.
- [ ] **A counter exists for long conversations.** Conversation-level budgets are enforced in your code: tally advisor calls on the client and drop the advisor tool from `tools` once the tally reaches your limit.
- [ ] **History is left alone.** The `advisor_tool_result` blocks from earlier turns can stay in the message history after the tool is removed. No stripping step is needed.
- [ ] **Thinking blocks are handled.** If the agent sends earlier thinking blocks back, taking the tool away can return a 400 error. Setting `prefix_mismatch_behavior` to `"drop_block"` avoids it.
- [ ] **Caching matches expected use.** The tool's `caching` option is on only for conversations likely to include three or more advisor calls. A budget of two consults per conversation means it stays off.
- [ ] **Effort was compared, not assumed.** A lower effort setting can reduce how often the executor calls the advisor. Test results exist for each candidate effort level on your models and workload, with the advisor present and with it absent.